**Q: One of my MCP tools uses `oneOf` at the root of its input schema: either an `id` or an `email`. Will Claude Code enforce that Claude picks exactly one?**

Don't count on it. The Claude API rejects `anyOf`, `oneOf`, and `allOf` at the top level of a tool's input schema. To keep such a tool usable, Claude Code takes the properties from all the branches and merges them into one object, so `id` and `email` end up side by side.

Whatever arguments Claude selects are passed on to your server, so your server code still has to check that the combination is valid. Note too that Claude Code skips the tool when it can't build a schema the API accepts, or when feature flag fetching is on but the flags haven't arrived.